**One configuration for everyone in a package**

For all developers on an API package to edit the shared package, avoid `dist/` and `build/` reads, and get worktrees with the same limited directories, the Claude Code settings need to be committed for that area:

```json
{
  "worktree": {
    "sparsePaths": [".claude", "packages/api", "packages/shared"],
    "symlinkDirectories": ["node_modules"]
  },
  "permissions": {
    "additionalDirectories": ["../shared"],
    "deny": ["Read(./**/dist/**/*)", "Read(./**/build/**/*)"]
  }
}
```

Save it as `packages/api/.claude/settings.json`. It takes effect for sessions launched from `packages/api/` directly and does not load inside a worktree created from such a session.